A freight company's dispatch assistant books pickups through a tool whose inputs include date strings, an optional loading note and a list of parcels. Its developer wants Claude to see finished calls, not only a list of field types, and asks what happens to samples attached to a tool.

On the Claude API, the objects placed in a tool definition's `input_examples` array are included in the prompt next to the tool's schema. Claude reads them as concrete patterns for well-formed tool calls. Those patterns signal three things: when an optional parameter should be included, which formats to use, and how to structure complex inputs. For the dispatch tool, the developer can supply one booking with a loading note and one without, write dates in the expected format, and show a parcel list laid out correctly. Every sample must be valid against the tool's `input_schema`.